A solo developer is adding a writing coach to a podcast-scripting tool and wants to try each new Claude capability as it appears. She isn't tied to any cloud vendor, and she would rather get her invoice and her help from the company that makes the model.

The first-party Claude API fits her case. It is the RESTful API at `https://api.anthropic.com`, and it gives direct access to the latest Claude models and features. Anthropic handles both billing and support. It is the best choice for new integrations, for full feature access, and for a direct relationship with Anthropic. On cloud platforms, by contrast, feature availability and timing vary by platform.

To begin, she needs a Claude Console account and a way to authenticate. On her own computer she signs in with the CLI:

```
ant auth login
```

Her code then sends messages to Claude with `POST /v1/messages`.